While debugging a failing API call, a freelance web developer watches Claude Code try to echo her access token to check its value. The command doesn't run, and she wonders whether her `.env` file is off limits.

It isn't. Her session is in auto mode, the Claude Code permission mode in which a classifier model reviews actions instead of asking her. By default the classifier blocks printing a live credential or token into the transcript or a file. Reading `.env` and sending credentials to their matching API are allowed by default, so Claude can still make the real call with the token.

A similar default applies to browser work. When Claude acts through Claude in Chrome, the classifier blocks browser actions that could send page content, cookies, or credentials off-origin.